Messages API token counting, which estimates input tokens before a message is sent to Claude, works with all models on these six platforms:

- Claude API
- Amazon Bedrock
- Claude Platform on AWS
- Claude Models on Google Cloud (Anthropic managed)
- Claude Models on Google Cloud (Google managed)
- Microsoft Foundry

Amazon Bedrock (bedrock-runtime) is a separate platform and is absent from this group, because token counting there covers only four models.